**Can the pause itself be marked as still in progress?**

It can't. A slow custom tool on the Claude Messages API may be answered with a running result, a `tool_result` whose `status` is `"running"`, but Claude's request to pause may not. An application with nothing to report either keeps the request unanswered for a while or closes it with an ordinary `tool_result`. That block answers the `wait` call of async tools. It belongs in the next `user` message, next to whatever late results the running calls have produced.